Developers on forums mix up two Zoom surfaces, carrying ideas from the Meeting SDK (which embeds meetings in one's own app) into Zoom Apps (web apps that run inside the Zoom client), and vice versa. That forum pattern is what a concept page in Anthropic's knowledge-work-plugins GitHub repository reports and sets out to untangle. It sits in the partner-built Zoom plugin, within the `zoom-apps-sdk` skill for the Zoom Apps SDK, and carries the title "Zoom Apps vs Meeting SDK (Common Confusion)".